**Packages install fine, yet web fetch comes back empty**

*In my Claude Managed Agents sandbox, dependency installs succeed, so networking clearly works. Web fetch gets no pages, though. Where should I look?*

Check the environment's `allowed_hosts` list. Working installs only show that package managers are allowed, as in this Python networking setting:

```python
"networking": {"type": "limited", "allow_package_managers": True}
```

That setting lets sandbox code reach public package registries and code hosts. Web search and web fetch run outside the sandbox, but with `limited` networking in Claude Managed Agents (beta) the `allowed_hosts` list applies to them too. When it holds no hosts, web fetch returns no pages and web search returns no search results.

Add the hosts your agent needs to that list. The field is named `allowedHosts` in the Java and PHP SDKs and `AllowedHosts` in C# and Go.